**JSON prompting that works on any Claude model**

Code that must pull JSON from Claude regardless of model should avoid ending requests with an assistant message. That practice, prefill, succeeds only on Claude Haiku 4.5 (legacy) and draws a 400 from Claude Opus 5.5, Claude Sonnet 5.5, Claude Fable 5.1, and Claude Haiku 5.5. The portable choices are asking Claude to wrap its JSON in XML tags and removing trailing text with a stop sequence. No Claude model is excluded from these tag-and-stop-sequence techniques.